**An error of two to four times in an eval budget**

Retries, agentic turn count, cache state and mode flags all change how many tokens an eval of a Claude app consumes. A survey of historical logs does not capture those conditions as the eval runs them, and neither does a dataset median, so estimates built that way routinely miss by 2-4×. The data that does capture them comes from a small trial run of the eval itself. Build the cost estimate solely on that pilot's `usage` values.